**Q: I've written a token verifier class. How do I actually switch auth on for my Python MCP server?**

Pass two arguments when you construct `MCPServer` in the Model Context Protocol (MCP) Python SDK: `token_verifier`, an instance of your `TokenVerifier` subclass (here `JWTTokenVerifier`), and `auth`, an `AuthSettings` object.

```python
from mcp.server import MCPServer
from mcp.server.auth.settings import AuthSettings

ISSUER = "https://auth.example.com"
MCP_SERVER_URL = "http://localhost:3000/mcp"

mcp = MCPServer(
    "Math",
    token_verifier=JWTTokenVerifier(),
    auth=AuthSettings.model_validate(
        {
            "issuer_url": ISSUER,
            "resource_server_url": MCP_SERVER_URL,
            "required_scopes": ["mcp:tools"],
            "validate_token_resource": True,
        }
    ),
)


@mcp.tool()
def add(a: float, b: float) -> float:
    """Add two numbers together."""
    return a + b
```

Set `ISSUER` to the exact `issuer` value in your authorization server's metadata; `MCP_SERVER_URL` is the URL clients connect to. Tools are registered afterwards with `@mcp.tool()`. Note that `validate_token_resource` needs SDK version 2.2, and earlier versions ignore it.